**Q: AirOps plugin for Claude: twelve tools, right? Full list?**

Twelve is correct. The Claude marketplace listing for AirOps, whose plugin gives access to a user's AirOps workspaces, Brand Kits and AEO analytics, names these tools in this order:

- `list_workspaces`
- `list_brand_kits`
- `get_brand_kit`
- `list_brand_kit_competitors`
- `list_personas`
- `list_topics`
- `list_aeo_prompts`
- `get_prompt_answers`
- `query_analytics`
- `list_pages`
- `get_page_details`
- `get_page_prompts`

Seven of the names begin with `list_`, four begin with `get_`, and `query_analytics` is the single one that starts with `query_`.